**`GetViewableSharingUserList()` in the Zoom Meeting SDK**

`GetViewableSharingUserList()` is the method on the share controller, `IMeetingShareController`, that returns the users who are currently sharing. The Zoom plugin's Windows Meeting SDK guide in anthropics/knowledge-work-plugins says to use it to get all sharing users when a meeting has multiple sharers. This reflects a difference between the two capture types: share capture draws its user list from the share controller, and video capture draws its list from the participants controller.

```cpp
IList<unsigned int>* sharingUsers = g_shareController->GetViewableSharingUserList();
```